A nonprofit's lone developer, Samir, moved from his personal Claude account to the charity's new organization by signing in from a second terminal. The remote link to his Claude Code session dropped with a note that the signed-in account or organization had changed, and he must decide which identity to continue under.

Claude Code's Remote Control offers a path for each choice.

To stay with the account now signed in, he runs `/remote-control` in his terminal session, which starts a new Remote Control session under the current account or organization. In VS Code, he runs `/remote-control` in a new conversation.

To go back, he runs `/login`, signs in to the previous account or organization, and then runs `/remote-control`.

If a "This session belongs to another account" dialog appears after he sends a message, he answers it and runs `/remote-control` again.